`docker compose run --rm setup` is the provisioning command in a Docker Compose deployment of MCP Tunnels (private beta), which links Claude to MCP servers in a private network. It creates a tunnel via the Tunnels API, generates a CA and a server certificate, registers the CA with Anthropic and writes every output to `./tunnel-data/`. The command takes its API token from the `API_TOKEN` environment variable, entered with hidden input. Revoke that API token before proceeding.

```shell
read -rs API_TOKEN && export API_TOKEN
docker compose run --rm setup
sudo cat tunnel-data/tunnel-domain
```

The last line prints the tunnel domain needed for the gateway config.